Two modes ship in a data-pipeline repair tool built on Claude Opus 4.8. One takes a single job description and works alone overnight, and the other lets an analyst chat back and forth while the fix takes shape. The logs show the chat mode consuming more tokens for similar repairs, and the developer suspects a bug.

The gap is a known tendency of Claude Opus 4.8. It tends to spend more tokens as an interactive, synchronous coding agent with multiple user turns than as an autonomous, asynchronous agent with one user turn. The main cause is that it reasons more after each user turn. That additional reasoning can improve long-horizon coherence, instruction following and coding capability over a long interactive session. The developer should read the higher count as a trade: more tokens in return for possible quality gains in long conversations.